`DISABLE_TELEMETRY` turns off the operational telemetry that Claude Code sends to Anthropic. Placed in the `env` block of managed settings, the policy an organization deploys to its developers, it covers everyone the policy reaches and doesn't depend on each person's shell.

```json
{
  "env": {
    "DISABLE_TELEMETRY": "1"
  }
}
```

The delivery route matters. Some sessions skip server-managed settings (policy delivered from the claude.ai console or a gateway), so the variable should also go out through MDM or a `managed-settings.json` file to turn telemetry off on developers' machines.